**Review checklist for a Claude Sonnet 4.6 computer use integration**

Each item reflects the sample code or recommendations in Anthropic's "Best practices for computer and browser use with Claude" (May 13, 2026).

1. **Screenshots are prepared before sending.** The sample `prepare_screenshot` function resizes with PIL's `Image.LANCZOS`, writes a PNG and returns the base64 string together with the display width and height.

2. **A sizing option has been chosen.** Option A is a fixed 720p, the simple and reliable route. Option B maximizes fidelity.

```python
# Option A: Fixed 720p (simple, reliable)
display_w, display_h = 1280, 720

# Option B: Max API fit (maximizes fidelity)
# display_w, display_h = compute_max_api_fit(native_w, native_h)
```

3. **Option B respects every bound.** `compute_max_api_fit` looks for the largest resolution within the API limits at the original aspect ratio. It starts from a height of `math.sqrt(MAX_PIXELS / aspect)`, where `MAX_PIXELS` is the total pixel limit and `aspect` is native width over native height. It caps the longer side at `MAX_LONG_EDGE`, the long-edge limit, and never returns more than the native width or height.

4. **The request identifiers match.** The sample calls `client.beta.messages.create` with `model="claude-sonnet-4-6"` and `betas=["computer-use-2025-11-24"]`, and declares this tool using the resized screenshot's dimensions:

```python
tools=[{
    "type": "computer_20251124",
    "name": "computer",
    "display_width_px": display_w,
    "display_height_px": display_h,
}]
```

5. **Text precedes the image.** The instruction block comes first in the content array and the screenshot follows it.

6. **Effort suits the workload.** Effort controls how much the model thinks before acting. For Claude 4.6 models, Anthropic recommended medium by default for its accuracy-to-cost ratio, low for high-throughput or cost-sensitive work, and high for complex one-shot tasks, although medium may reach the same eventual success rate where retries are supported. The medium setting is written as:

```python
thinking={"type": "adaptive"},
output_config={"effort": "medium"},
```